**Q: Commands to get the MCP server-building skills into Claude Code?**

Run two commands in Claude Code, in this order. The first adds `anthropics/claude-plugins-official` as a plugin marketplace, and the second installs the `mcp-server-dev` plugin:

```bash
/plugin marketplace add anthropics/claude-plugins-official
/plugin install mcp-server-dev
```

That plugin is the reference set of agent skills for Model Context Protocol (MCP) development. It gives you three skills: `build-mcp-server`, `build-mcp-app` and `build-mcpb`. These particular commands are for Claude Code. In other agents, you check the skills or extensions catalog, or clone the skill directories into the agent's skills location.